Volunteer maintainer Priya looks after a small open-source library on weekends. After reading a contributor's changes she usually retypes her notes, with file names and line numbers, into a message asking for fixes. She wonders whether notes made while reading could become that message directly.

A diff review playground does this. It is a single-file interactive HTML page built from the playground skill's diff review template, part of the playground plugin in the GitHub repository anthropics/claude-plugins-official. Such a page displays git diffs, meaning the lines that a change adds and removes, with syntax highlighting. Users click lines to add comments, and the comments become part of the generated prompt for code review feedback.

Priya reads the highlighted diff, clicks each line that needs work and saves a remark. The prompt panel collects her remarks, and she copies the result back into Claude.